`smart_classifier`, an example listener (event-driven TypeScript script) in the email-agent demo of Anthropic's claude-agent-sdk-demos repository, handles spam before anything else. When the `classification` object returned by Claude has the category `"spam"`, the handler archives the email, adds the label `"spam"` and returns, so no notification is sent.

```typescript
if (classification.category === "spam") {
  await context.archiveEmail(email.messageId);
  await context.addLabel(email.messageId, "spam");
  return; // Don't notify for spam
}
```